A vineyard's harvest-planning tool needs a cloud workspace for its AI agent. The Java developer keeps trying to put the network settings directly beside the workspace name, and cannot work out which builder holds which.

In the Anthropic Java SDK, a Claude Managed Agents environment (beta) is described by three nested builders. `EnvironmentCreateParams` is outermost, with `.name(...)` and `.config(...)`. The config is a `BetaCloudConfigParams`, which has `.networking(...)`. The networking value is a `BetaLimitedNetworkParams`. One package, `com.anthropic.models.beta.environments`, contains all three.

```java
import com.anthropic.models.beta.environments.BetaCloudConfigParams;
import com.anthropic.models.beta.environments.BetaLimitedNetworkParams;
import com.anthropic.models.beta.environments.EnvironmentCreateParams;

var params = EnvironmentCreateParams.builder()
    .name("harvest-env")
    .config(BetaCloudConfigParams.builder()
        .networking(BetaLimitedNetworkParams.builder()
            .allowPackageManagers(true)
            .allowMcpServers(true)
            .build())
        .build())
    .build();
```

The finished `params` object goes to `client.beta().environments().create`.